**Writing unit tests for a loop that follows Managed Agents workflow runs. Which event sequences are supposed to make it return?**

Two, and only two, in the standard loop for dynamic workflows in Claude Managed Agents (beta). The first is a `session.status_idle` event whose `stop_reason.type` is `"end_turn"` while the set of open runs (started, not yet ended) is empty. The second is `session.status_terminated`, which exits without looking at open runs. In Python:

```python
case "session.status_idle":
    if not open_runs and event.stop_reason.type == "end_turn":
        break
case "session.status_terminated":
    break
```

Useful negative tests include an `end_turn` idle with one run still open and a `budget_reached` idle with none open. Both should leave the loop waiting. A termination with runs still in the set should end it.